Consider a Claude API request that declares a custom order lookup tool, the bash tool, the web search tool and the browser use toolset. Sample inputs that demonstrate a call can be attached to the first two, since one is user-defined and the other is an Anthropic-schema client tool. Web search can't take them because it is a server tool, and `browser_toolset_20260801` is excluded, as are `computer_toolset_20260801` and the wait tool. The tool definition property that holds these example input objects is `input_examples`.